# Sales-side and purchasing-side contracts in escalation-flagger

Before it routes a contract issue to an approver, the escalation-flagger skill of the commercial-legal plugin (anthropics/claude-for-legal) has Claude work out which side of the deal the company is on. The answer decides which half of the team's playbook applies.

| | Purchasing-side | Sales-side |
|---|---|---|
| The counterparty is | a vendor or supplier providing goods or services | a customer buying the company's product or service |
| Playbook section Claude reads | `### Purchasing-side playbook` | `### Sales-side playbook` |

The side is usually obvious from the counterparty's role. Where it isn't, the skill tells Claude to ask.

The distinction matters because, in the skill's words, "a term that's fine on one side can be a hard-no on the other." Claude reads the matching section to judge whether the term sits inside the fallbacks, the positions the team has documented as acceptable, or sets off an automatic escalation. A term inside the fallbacks in the commercial-legal practice profile doesn't need to go up, and the skill instructs Claude not to escalate things that are actually fine.

When an issue does need escalating, both sides lead to the same kind of message. Claude addresses it to a named person or role, not to a vague group like "legal leadership." The draft covers the contract's wording, the playbook's position, the options and a recommendation, and a decision-by date. It also states which side the company is on, so that the approver knows which playbook was applied.